**Q: Our shared Claude Code memory looks empty this morning. Can I find out whether someone wiped the whole thing at once?**

The Claude Compliance API feed can answer that. Query `GET /v1/compliance/activities` for `claude_code_team_memory_updated`, the activity recorded when Claude Code team memory shared with the organization is updated. It has a required boolean, `deleted_all`, which is true when the entire team memory store for that scope was deleted in one request. The required `actor` field shows who or what made the change.

```
GET /v1/compliance/activities?activity_types[]=claude_code_team_memory_updated
```

The flag describes a single request that deleted the whole store. If you find no event with `deleted_all` set to true, look at the optional `keys_deleted_count` on each event, which gives the number of team memory entries removed.